**Q: Which plans get Claude Code cloud sessions? My company uses custom roles and I can't start one.**

Claude Code cloud sessions, which run on cloud infrastructure, come with Pro, Max, Ultra, and Team plans. Enterprise users get them when their seat includes Claude Code.

Custom roles add a second requirement. If they govern your access, one of your roles must include the cloud sessions permission before you can start sessions on Anthropic's infrastructure from the browser, the apps, or the terminal. Ask an Owner to add that permission to one of your roles at **Organization settings > Roles**. Note also that organizations with Zero Data Retention enabled or with customer-managed encryption keys (CMEK) can't start cloud sessions.